**MCP tunnel setup returns 404. The tunnel clearly exists in claude.ai. Now what?**

The fix depends on the text that accompanies the 404 in the setup log for your Claude Enterprise MCP tunnel.

With `Tunnel not found`, put the tunnel ID you configured next to the one on the tunnel's page under **Organization settings > Tunnels**. If they differ, correct your ID and run setup again. If they're identical, your setup token belongs to another tunnel, so run setup with a new token.

A 404 with any other message needs two checks. Use images that passed release verification, and confirm that any forward proxy in the path passes the `anthropic-beta` header.